**When `CLIENT_ID/.default` doesn't resolve in Entra**

The scope `CLIENT_ID/.default` fails to resolve on a Microsoft Entra ID registration that lacks an **Application ID URI**. An admin adds one at App registration → **Expose an API** → **Set** and keeps the default value `api://CLIENT_ID`. The registration itself is a native or public application that has a loopback redirect URI and carries no client secret, the same as the one for gateway single sign-on, which may be reused. Claude Desktop uses it for PKCE sign-in to a bootstrap server, the organization's HTTPS configuration endpoint.